**Should I write a filter that turns off Claude's orchestration mode before small talk, so that a quick question doesn't launch a swarm of agents?**

The example already addresses that case through its mode reminder, the mid-conversation system message that tells the model the mode is active. That reminder instructs the model to handle trivial or conversational requests solo. In the Python example, which runs `claude-opus-5-6`, you should therefore expect a direct reply to such messages while the mode stays on.

Fan-out to parallel subagents is the default only for substantive requests. Those requests are where the cost sits: one of them can spawn many subagent conversations and multiply token usage, so reserve the mode for work that justifies the expense.